**What is LawVu? I came across it in the Claude marketplace and can't tell who it's for.**

LawVu is meant for in-house corporate legal teams, meaning the lawyers who work inside a company. Its Claude marketplace listing carries the tagline "Operating system for in-house legal teams" and describes the product as "the legal operating system" for those teams. By LawVu's own description, it brings six things together in one unified platform: matter management, contract lifecycle management, spend, intake, documents and a knowledge base. The listing offers an "Add to Claude" option, which connects Claude to the data a legal team keeps in LawVu.